**`~/.claude/settings.json` in Claude Code**

`~/.claude/settings.json` is Claude Code's user settings file, stored in the `.claude` folder of your home directory. Its keys apply to you in every project on that machine. It is intended for personal preferences: theme, editor mode, default model and your own permission rules. The file has no effect on a teammate's machine, and it doesn't reach a Claude Code cloud session, which runs on a different machine.